**If I delete a Claude Code cloud session by accident, can I get it back?**

No. Deleting a cloud session, meaning a Claude Code session that runs on cloud infrastructure, removes it from claude.ai/code, and the action can't be undone. The safeguard comes beforehand: you are asked to confirm before the session is deleted, so check that it's the right session at that prompt.

When you only want a tidier sidebar, archive the session instead. Archiving takes it out of the sidebar's session list, and you can put it back later by finding it in the archived sessions list, opening its **⋯** menu, and selecting **Unarchive**.